**Timeline of a SMART on FHIR EHR launch**

This sequence follows smart-auth.md, a reference file of the fhir-developer skill in Anthropic's experimental Claude for Healthcare plugin. SMART on FHIR is the OAuth 2.0-based authorization framework for FHIR APIs, and an EHR launch starts from the electronic health record (EHR) system.

1. The EHR redirects to the app, passing `iss` and `launch`: `GET https://app.example.com/launch?iss=https://fhir.hospital.org&launch=abc123`.
2. The app fetches `https://fhir.hospital.org/.well-known/smart-configuration` to find the authorization endpoints.
3. It redirects to the authorization endpoint with `response_type=code`, `client_id`, `redirect_uri`, `scope`, `state`, `aud` and `launch`. Here `aud` is the FHIR server URL.
4. The user authenticates and authorizes.
5. The authorization server redirects back with `code` and `state`: `GET https://app.example.com/callback?code=auth_code_here&state=xyz789`.
6. The app POSTs `grant_type=authorization_code`, `code`, `redirect_uri` and `client_id` to the token endpoint as `application/x-www-form-urlencoded`.
7. The token response arrives with launch context:

```
{
  "access_token": "eyJ...",
  "token_type": "Bearer",
  "expires_in": 3600,
  "scope": "launch patient/Patient.rs patient/Observation.rs",
  "patient": "123",
  "encounter": "456"
}
```

The `patient` and `encounter` values come from the `launch` scope, which provides EHR launch context. Other scopes change what the response holds. For standalone selection, `launch/patient` returns `patient` and `launch/encounter` returns `encounter`. Requesting `openid fhirUser` provides the user's identity as an `id_token` with a `fhirUser` claim. A `refresh_token` comes with either `offline_access`, which makes it persistent, or `online_access`, which binds it to the session.